`CreateWorkspace` and `ListWorkspaces` are examples of account-scoped IAM actions on Claude Platform on AWS. The `aws-external-anthropic:*` wildcard includes them, but a statement whose `Resource` is a workspace ARN silently filters them out. To let a service account enumerate workspaces, give `ListWorkspaces` a separate statement:

```json
{
  "Effect": "Allow",
  "Action": "aws-external-anthropic:ListWorkspaces",
  "Resource": "*"
}
```